The plugin versions resource in the Claude Enterprise Plugins API has four endpoints. `GET` on the `versions` path returns a plugin's version history, and `POST` on it uploads a new version. Appending `{version}` looks up one version, and appending `{version}/content` downloads the files of that version.

```
GET  /v1/organizations/plugins/{plugin_id}/versions
POST /v1/organizations/plugins/{plugin_id}/versions
GET  /v1/organizations/plugins/{plugin_id}/versions/{version}
GET  /v1/organizations/plugins/{plugin_id}/versions/{version}/content
```